Ingrid, an IT administrator, wants one startup step to run in her organization's Claude Code cloud sessions without asking each developer to configure it. Some teams use Anthropic's machines and others use compute the company operates.

Which hooks run depends on the type of environment. In an Anthropic-hosted environment, Claude Code runs hooks from the organization's server-managed settings, so Ingrid can define a SessionStart hook there, a command that runs after Claude Code launches. She should expect gaps, since some sessions, such as Claude Tag sessions, don't receive those settings.

A self-hosted environment has additional sources. Claude Code also runs the hooks the operator seeded from the runner host's `~/.claude/`. It runs the hooks in the runner image's managed settings file too, provided that file is one of the managed sources Claude Code applies. Developers' user-level `~/.claude/settings.json` hooks stay on their own machines.